`speed: "fast"` and `output_config.effort` are treated separately from the ordinary matching rules on a Claude fallback credit retry (beta), which redeems a refusal's token on another model. The speed setting may be removed, may not be added, and may remain only if the fallback model has fast mode. Top-level effort may be changed, added or removed on the Claude API, Claude Platform on AWS and Microsoft Foundry. That freedom ends when the token came from a message thread, or when the retry must also leave out `thinking` or `output_config.task_budget`.